# Questions about stale and malformed credentials in Claude Code

**I have a subscription. Why would Claude Code send an API key?**
An `ANTHROPIC_API_KEY` exported from your shell profile or loaded from a `.env` file can be used for requests in place of an active subscription.

**That key belongs to a disabled organization. Where do I remove it for good?**
On macOS or Linux, delete any `export ANTHROPIC_API_KEY=...` line from `~/.zshrc`, `~/.bashrc` or `~/.profile`. Windows users should check `$PROFILE`, the PowerShell profile, along with their User environment variables. Should the same message come back once the variable is unset, clear the key from loaded `.env` files and from the `env` block of your settings files.

**When does `/login` fix a disabled-organization message?**
It is one remedy for `Your ANTHROPIC_API_KEY belongs to a disabled organization · Update or unset the environment variable`, which appears when Claude Code has no claude.ai login to fall back on. Unset the key first, then run `/login` in a session. Alternatively, substitute a key from an active Console organization. In bare mode, replace the key.

**What if I see `API Error: 400 ... This organization has been disabled.`?**
Use `/status` in a session to identify the credential, then replace it. For a saved login, sign in with another account or contact support.

**Can a credential fail without being rejected by the API?**
Yes. Claude Code stops a request when a header value contains a character HTTP headers can't carry. A bad `ANTHROPIC_API_KEY` caught this way is reported as `Invalid API key` with a trailing description of the problem. A bad saved `/login` credential is reported as `Not logged in`, and running `/login` stores a fresh one.